**When a tag can be removed but not assigned**

Cleaning an old tag off a project may work while assigning a different value under the same key is refused, and extending that key's value list is refused too. In the project tags beta of the Claude Admin API, this is the behavior of an archived tag key. A narrower case affects one value only: projects lacking that value can't be given it. That describes an archived value on a tag key's list.